**Our Claude agent uses the wait tool, and some `tool_result` blocks carry a `status`. Tools work in batches, so we can batch these conversations unchanged, correct?**

Not unchanged. Tools in general do work in the Claude Message Batches API, the endpoint (`POST /v1/messages/batches`) that processes Messages API requests asynchronously at 50% of standard prices. Async tools are the exception, and both things you named belong to that category: a batch request can't use the wait tool, and it can't include `status` on a `tool_result`.

Go through each request before adding it to a batch. One that includes the wait tool or has a `tool_result` with a `status` can't be batched in that form. Requests that depend on async tools need to be sent outside the Message Batches API.